**Seven indicators for moderating content with an LLM such as Claude**

Seven indicators suggest using a large language model (LLM) such as Claude for content moderation in place of a traditional machine learning (ML) or rules-based approach:

1. Implementation should be cost-effective and rapid.
2. Semantic understanding and quick decisions are both wanted.
3. Policy decisions must be consistent.
4. Moderation policies are likely to change over time.
5. Decisions need interpretable reasoning.
6. Multiple languages must be supported without maintaining separate models.
7. Multimodal support is required.